`anthropic::types::beta::environments` supplies the three Rust types used to create a limited-network cloud environment for Claude Managed Agents (beta). `EnvironmentCreateParams` is the create request, `BetaCloudConfigParams` is the cloud config passed to its `.config(...)`, and `BetaLimitedNetworkParams` is the value handed to `.networking(...)`. One `use` statement brings in all three.

```rust
use anthropic::types::beta::environments::{
    BetaCloudConfigParams, BetaLimitedNetworkParams, EnvironmentCreateParams,
};
```